Leftover pieces of old output that linger in a Claude Code session until the terminal window gets resized point to a terminal that merges positioned writes incorrectly. The symptom shows up most often in Windows Terminal and other hosts built on ConPTY, though it isn't limited to them. It comes from how Claude Code's fullscreen rendering works: that research preview renderer transmits just the changed cells for each frame, so a terminal that mishandles those writes leaves stale text behind.